Account managers at an advertising agency upload pitch decks to Claude, and the agency wants outdated templates turned away at upload. The developer expects to design a separate reply format for files.

None is needed. With Inference hooks (Claude Enterprise only) and file checks turned on, the agency's AI security server receives a file frame and answers with the usual verdict body over HTTP 200. `allow` lets the file proceed. `deny` refuses that upload: Anthropic neither stores the file nor passes that copy to Claude.

```json
{"action": "deny", "deny_reason": "Use the current deck template."}
```

Two limits apply. Text that the app reads itself and sends along with the message might not be stopped by the deny. And unlike on other frames, the `deny_reason` might not reach the member who uploaded the file.